A product manager at a legal-tech startup is drafting the title and blurb for a new plugin. He wants to call it "IP Licensing" and has pasted the blurb from a word processor.

Four marketplace invariants, rules that `anthropics/claude-for-legal` inherits from `claude-plugins-official`, govern these fields:

- **I2**: no two plugins may share a name.
- **I3**: `description` must be 10–2000 characters, with no leading or trailing whitespace.
- **I10**: `name` and `description` may contain no hidden Unicode, such as zero-width characters or bidi controls.
- **I11**: `name` must match this pattern:

```
^[a-z0-9][a-z0-9-]{1,63}$
```

His proposed title fails I11, because the pattern allows only lowercase letters, digits and hyphens, and the first character cannot be a hyphen. He needs a conforming name that no existing plugin uses, and he should check the pasted blurb for invisible characters and stray spaces at either end.